Every request that Tomás sends to Claude Code begins with a pasted line in capitals: "DO NOT CHANGE ANYTHING YET, JUST LOOK." He has inherited an old invoicing service and wants an approach worked out before a single file is touched.

Plan mode in Claude Code replaces that pasted warning. While it is on, Claude can't edit files. Claude is still active, though: it reads files and runs shell commands to explore, gathering information about how it will tackle the implementation.

It is also the fastest way to handle the first two steps, Explore and Plan, of the Explore, Plan, Code, and Commit workflow. Tomás presses Shift + Tab until the status bar shows "plan mode on", describes the invoicing change, and receives a plan of action to review.